A pop-up holiday market hires a developer to build a gift-finder assistant on the Claude API. She plans to give its credential a one-week life for testing and extend it if the organizers approve the launch.

That plan won't work. A Developer API key's expiration is chosen at creation, on the API keys page in the Claude Console (`platform.claude.com/keys/api-keys`), and it can't be changed afterward.

The presets are 3 hours, 1 day, 7 days, and 30 days. A custom date and time is also possible. If the organization has a maximum expiration policy, the Console limits presets and custom dates to that maximum.

She can pick the 7 days preset for testing and create a second key for launch, or set a custom date at the market's close from the start, provided any policy maximum allows it.